Five hours and one week are the two reset intervals for included usage on paid Claude plans. The five-hour interval belongs to the session limit, which most paid plans have and which verified Ultra accounts do not. The once-a-week interval belongs to the weekly limit, found on most paid plans including Ultra. Subscribers on Max or Ultra have a second once-a-week reset to track, since those two plans set a separate weekly limit for Fable.